An operations engineer at a logistics company is tired of setting up her company's Claude account by hand. She would rather describe it in configuration files that she can review and rerun.

The Anthropic Terraform provider is built for that job. It manages an Anthropic organization and its Claude Managed Agents resources as code. Anthropic maintains it, and it lives in the GitHub repository anthropics/terraform-provider-anthropic. It is in public beta.

She writes a Terraform configuration that uses `source = "anthropics/anthropic"` and describes the resources she wants, such as a workspace:

```hcl
resource "anthropic_workspace" "research" {
  name = "research"
}
```

After setting up a credential, she runs `terraform init` and `terraform apply`. The repository's `examples` directory holds complete configurations that she can start from.